A trial team that intends to seek a claim based on its secondary endpoints should align its statistical plan for multiplicity adjustment with those objectives. Adjustment for multiplicity, which accounts for testing several endpoints, is expected for primary and secondary endpoints alike. Both points are made in Section 3, Objectives and Endpoints, of `FDA-Clinical-Protocol-Template.md`, the template behind the clinical-trial-protocol skill in the anthropics/healthcare repository.